An IT administrator keeps an inventory of the add-ons that colleagues want to use with Claude, and for each one he records the tools it lists. The legal team has asked for a plugin that suggests external lawyers, so he needs the exact entry.

The plugin is TopCounsel by The L Suite, and its Claude marketplace listing names a single tool:

```
find_outside_counsel
```

That one identifier is the full tool list shown for TopCounsel. Its name matches the plugin's stated purpose, which is to find the right outside counsel, lawyers hired from beyond the company's own staff, for a specific matter, based on insights and rankings from The L Suite, a community of in-house counsel. In his inventory, the administrator writes `find_outside_counsel` next to TopCounsel, in lowercase with underscores.